`ttl`, inside the `caching` object of the Claude API advisor tool definition (beta), sets the lifetime of cache entries for the advisor model's prompt. It accepts `"5m"` or `"1h"`, and `"5m"` is the default. The `caching` object as a whole has the same shape as a cache breakpoint:

```json
"caching": {"type": "ephemeral", "ttl": "5m"}
```

Leaving out `caching` altogether is different from taking the default TTL, because the advisor's prompt is then not cached.